**Who qualifies as a `predefined_agents` entry**

A `predefined_agents` entry that references another agent in Claude Managed Agents (beta) must point to one without `multiagent` set. The reason is that an agent can delegate to only one level of agents. The restriction covers the list under `subagents` and the list under `workflows` alike. If a create or update request names another agent that has its own `multiagent` block, the request fails with a 400 validation error. Both lists are settings of the `multiagent_20261001` type, unavailable on Amazon Bedrock.